Claude Code 2.1.84 changed how issue and pull request references are linked. A reference becomes a clickable link only when it is written in the full form, and a bare `#123` is no longer auto-linked:

```
owner/repo#123
```

The release also began hiding slash commands that are unavailable for the current auth setup, such as `/voice`, `/mobile`, `/chrome` and `/upgrade`, instead of showing them.